A newsroom's research assistant uses subagents to pull archive photos. After a crash, the client rebuilds its to-do list from every thread's events, and some photo requests show up twice. The developer also isn't sure which calls belong on the list.

When reconnecting to a Claude Managed Agents session with async tools (beta, header `managed-agents-2026-04-01`), two kinds of call go into the starting collection. One is custom tool calls, which the client's own code answers. The other is calls whose `evaluated_permission` is `ask`. That field is `evaluatedPermission` in Java and PHP, and `EvaluatedPermission` in C# and Go. The duplicates appear because the primary thread also lists its subagents' calls, so the client keeps one entry for each call. The collection is then filtered to remove calls that no longer need an answer.